**Newbie here, sorry! I'm reading the Managed Agents event stream and looking for a top-level `text` string with the agent's reply, but I can't find one. Where are the words?**

They are one level deeper. In Claude Managed Agents (beta, header `anthropic-beta: managed-agents-2026-04-01`), the agent's output arrives in events of type `agent.message`. That event has a `content` field, which is an array of blocks rather than a string. A text block has `"type":"text"` and keeps its words in its own `text` field:

```
event: agent.message
data: {"type":"agent.message","id":"sevt_...","content":[{"type":"text","text":"I'll review..."}],"processed_at":"..."}
```

Filter the stream for `agent.message`, parse the JSON on the `data:` line, loop over `content`, and read `text` from the text blocks. Here that gives you "I'll review...".